`mcp_servers`, the MCP connector field to edit when Claude Opus 5.6 rejects a server name, is spelled differently across SDKs: `mcpServers` in Java and PHP, `McpServers` in C#, and `MCPServers` in Go. Its companion field `tools` becomes `Tools` in C# and Go. The `server_name` field of `mcp_tool_use` blocks, which needs the new name in a running conversation, is `serverName` in Java and PHP and `ServerName` in C# and Go.